**Ran `/status` in Claude Code and the organization policy says it wasn't fetched. What's causing that?**

If the `Organization policy` line reads `not fetched with a custom ANTHROPIC_BASE_URL`, your session has `ANTHROPIC_BASE_URL` pointing at an LLM gateway. Claude Code shows that text in `/status` for such sessions. The variable may come from your shell or from a settings file, including the repository's `.claude/settings.json`.

Admins should know one consequence: in these sessions, developers can run dynamic workflows even when they've been turned off on the Claude Code admin settings page (claude.ai/admin-settings/claude-code). Setting `disableWorkflows` to `true` in a managed settings file or MDM policy keeps them off in gateway sessions too.